**Can I pull Capital Group's research into Claude, and do I need anything special for it?**

Yes. Capital Group has a listing in the Claude Marketplace, at claude.com/marketplace/plugins/capital-group, that gives you access to the firm's latest investment thinking inside Claude. The listing's tagline is "Investment and portfolio insights, right in your workflow," and it carries an "Add to Claude" button. There is one condition to check first: the plugin requires a Capital Group Capital Ideas Pro account. Having access to Claude does not meet that requirement, because the account in question is held with Capital Group.